# Design note: version boundaries for Auto mode in a Claude Desktop on 3P fleet

Auto mode relies on a safety review of Claude's actions, done by the model provider or by Claude Code's built-in safety check. Several behaviors depend on the Claude Desktop version, which matters while devices update at different times.

**5.11492.0: user-level variables.** `CLAUDE_CODE_AUTO_MODE_MODEL` is Claude Code's environment variable for the classifier model. Before this version, Code sessions could pick it up from a user's shell profile, the device's environment variables, or the variables a user saves in Code. From this version on, tasks and Code sessions ignore those values. They also ignore the variable in a user's `~/.claude/settings.json`.

**5.11492.5: managed settings win.** When Claude Code managed settings on the device set the variable, tasks and local Code sessions prefer it to the `autoModeClassifierModel` key. Earlier versions ignore the managed value. A device with two different IDs therefore changes model without warning on update, so the same ID should be used in both.

**19.9903.1: after the built-in check ends.** The check ends for all organizations, and selecting a model doesn't revive it. Once it has ended, this version and later ones give `autoModeClassifierModel` no effect, and Claude Desktop asks the provider for the review even where server-side Auto mode checks are off. The key can be removed when the check has ended and all devices are updated.

**20.24353.0: Claude in Chrome.** From this version, Claude in Chrome calls run without a review when the session is in bypass permissions mode. Earlier versions allow that only after the built-in check ends. A `permissions.allow` rule is no substitute: in a Code session the classifier still reviews calls such as a navigation, typing, or running a script, and Claude Code asks the user where the classifier can't run.